At a remote design agency, a latecomer to the team's custom video room sees only her own face, though four colleagues already have cameras on.

In the Zoom Video SDK for web, existing participants' videos don't render automatically for someone who joins mid-session. The Video SDK troubleshooting guide in the partner-built Zoom plugin for Claude (anthropics/knowledge-work-plugins) renders them manually after joining:

```javascript
async function renderExistingParticipants() {
  await new Promise(resolve => setTimeout(resolve, 500));
  
  const users = client.getAllUser();
  const currentUserId = client.getCurrentUserInfo().userId;
  
  for (const user of users) {
    if (user.bVideoOn && user.userId !== currentUserId) {
      const element = await stream.attachVideo(user.userId, VideoQuality.Video_360P);
      document.getElementById(`video-${user.userId}`).appendChild(element);
    }
  }
}
```

The function waits 500 ms and loops over `client.getAllUser()`. For each user whose `bVideoOn` is true and whose `userId` isn't the current user's, it attaches the video and appends the element.